**Working abroad, reporting in the client's hours**

Mariana is a freelancer in São Paulo whose client is in Ireland. She writes up her work in Irish time, and she has considered changing her laptop's clock so that Claude Code's timestamps match.

Claude Code's `timeZone` setting handles this without touching the system clock. It takes an IANA time zone name, such as `"UTC"` or `"Europe/Dublin"`, and shows the times that `timeFormat` controls (the turn duration message and transcript viewer timestamps, for example) in that zone. She adds it to a settings file, on Claude Code v2.1.257 or later:

```json
{
  "timeZone": "Europe/Dublin"
}
```

If she still sees São Paulo time, the name may be misspelled: Claude Code uses the system time zone for a name it doesn't recognize, just as it does when the key is unset, which is the default. When `timeFormat` is `"24-hour-utc"`, times stay in UTC and `timeZone` is ignored.